A library consortium's developer edits the sign-in description that its interlibrary loan server publishes, then hunts through claude.ai for a refresh button. The server reaches Claude through an MCP tunnel connector in Claude Enterprise, and the edited document is its OAuth metadata.

No such button exists. Claude keeps a saved copy of the metadata, and that copy can't be cleared. The edit takes effect only when Claude reads the metadata again at a sign-in, so the developer has to wait for that read.

One group of values sits outside the saved copy. If the connector has a Tunnel OAuth configuration, where fields such as **Authorization endpoint** and **Token endpoint** are set, the saved copy doesn't affect the issuer and endpoints entered there.